Mei is a product engineer at a finance software company. She has to write the small file that tells Claude's apps what her team's bundle is called, who made it, and which release it is, and she wants to include only fields that work everywhere.

That file is the Claude plugin manifest, stored at `.claude-plugin/plugin.json`. The fields that every app and Anthropic's directory read are `name`, `displayName`, `version`, `description`, `author`, and `license`. The `author` value is an object with `name` and `url`.

```json
{
  "name": "expense-reports",
  "displayName": "Expense Reports",
  "version": "1.0.0",
  "description": "File, track, and approve expense reports from a conversation, using your finance system's connector and your company's approval rules.",
  "author": { "name": "Example Corp", "url": "https://example.com" },
  "license": "MIT"
}
```

Mei should choose `name` carefully, since it is the plugin's permanent identity. For the other fields a manifest can contain, she can consult the manifest reference in the Claude Code docs.